**Follow-ups to subagents (Claude Managed Agents, beta)**

A follow-up is a further message from the coordinator agent to a subagent that it already called in the same multiagent session. It works because threads, the separate event streams in which each agent runs, are persistent. The subagent that receives the follow-up retains its prior turns, so the earlier task and its work on that task are still part of its conversation history when the new message arrives.